# Reference: which Claude model reads whose thinking blocks

On the Claude Platform, a replayed `thinking` block is used only if the model receiving the request can read blocks from the model that produced it. A readable block on an unchanged history is kept and `input_transformations` is `[]`. An unreadable block is left out, and the request still returns 200. The rules hold on every platform that offers both models.

| Receiving model | Other models it reads |
|---|---|
| Claude Haiku 5.5 | Claude Sonnet 5, Claude Opus 4.8, Claude Haiku 4.5 and earlier models |
| Claude Sonnet 5.6 | Claude Opus 5.5, Claude Sonnet 5.5, Claude Haiku 5.5, Claude Opus 5, earlier Opus, Sonnet and Haiku models |
| Claude Opus 5.6 | Everything in the Claude Sonnet 5.6 row, plus Claude Sonnet 5.6, Claude Fable 5.2 and Claude Mythos 5.2 |
| Claude Fable 5.2, Claude Mythos 5.2 | Each other, Claude Opus 5.5, Claude Sonnet 5.5, Claude Haiku 5.5, Claude Fable 5.1, Claude Mythos 5.1, Claude Opus 5, Claude Fable 5, Claude Mythos 5, earlier Opus, Sonnet and Haiku models |

**Gaps for Claude Haiku 5.5.** It does not read Claude Opus 5, Claude Opus 5.5, Claude Sonnet 5.5, or any Claude Fable or Claude Mythos model.

**Read from the producer's side.** Six other models accept Claude Haiku 5.5's blocks: Claude Opus 5.5, Claude Sonnet 5.5, Claude Fable 5.2, Claude Mythos 5.2, Claude Opus 5.6 and Claude Sonnet 5.6. A conversation can go from Claude Haiku 4.5 to Claude Haiku 5.5 and then to any of the six with its reasoning intact. Claude Sonnet 5.6's blocks have one outside reader, Claude Opus 5.6, and Claude Opus 5.6's have none; every other move away from either model drops the reasoning.